A coworking operator closes one of its locations, and the developer's offboarding tool must drop that location's Slack channel from the company's Claude setup. The removal keeps coming back with status `400`.

The tool calls the Claude Tag API, a beta for Claude Enterprise organizations only. This API refuses to remove a channel whose own or inherited setting turns Claude on, and it answers with the code `slack_channel_enabled`:

```text
id: Claude is on in this channel; set `enabled` to false on the channel and then remove it
```

Offboarding therefore takes two requests. The first sets `enabled` to false on the channel, and the second removes it. An inherited setting counts as much as the channel's own. One exception exists: an organization under a restricted compliance configuration, such as zero data retention, can remove a channel while Claude is on in it.